# The consolidated dataset in Claude for Manufacturing

Claude for Manufacturing is an Anthropic plugin in the anthropics/claude-plugins-official GitHub repository. Its `data-consolidate` skill merges a plant's scheduled exports and its connector data into one working dataset.

The dataset draws on three families of records. The ERP (enterprise resource planning system) supplies items, sales orders, production work orders, purchase orders, inventory, routings and closed-job operation actuals. The CMMS (computerized maintenance management system) supplies assets and maintenance work orders. The Microsoft 365 export folder supplies files from the MES (manufacturing execution system), the historian, the quality system and the planning tool.

The skill explains its existence with a claim about plants: most real manufacturing data arrives as a file, not through a connector. A plant already schedules exports from its MES, historian, inspection system and planning tool, and these usually land on a shared drive to feed somebody's spreadsheet. The skill reads that folder together with any live connectors, joins on identifiers the plant already uses, and returns one dataset in which every unmatched record is explained.

Within the plugin this makes `data-consolidate` the foundation layer. Skills that depend on data read its dataset by default instead of returning to the raw sources, and no other skill joins the sources or classifies key mismatches. The words "by default" are meant exactly. Three skills also read a raw export, and correctly so, since the dataset holds no high-frequency sensor trace and a normalized value can differ from the value as recorded. The contract `shared/contracts/consolidated-dataset.md` covers this under *What this dataset is authoritative for*.

Each run emits two outputs: an XLSX dataset and an HTML data quality report.